**Q: I have dates, values and a category column in pandas. How does the data-visualization skill in Anthropic's Data Analyst plugin get one line per category?**

**A:** The time-series pattern in this skill from anthropics/knowledge-work-plugins loops over `df.groupby('category')` and plots each group as its own line with `linewidth=2`, using the group's label for the legend. It places a framed legend at the upper left and formats the dates on the x-axis with `fig.autofmt_xdate()`. The relevant lines are:

```python
fig, ax = plt.subplots(figsize=(10, 6))

for label, group in df.groupby('category'):
    ax.plot(group['date'], group['value'], label=label, linewidth=2)

ax.legend(loc='upper left', frameon=True)
fig.autofmt_xdate()
```